**Editing a system prompt as a file change in Claude Managed Agents**

When a teammate rewrites an agent's system prompt, the edit can be reviewed like any other change in the repository, since Claude Managed Agents lets agents and environments exist as version-controlled definition files. The step that carries those files to the platform is `ant apply`. A dry run shows the full plan and changes nothing:

```sh
ant apply --dry-run -v agents/<name>.md environments/<name>.yaml
```

Dropping `--dry-run -v` performs the sync. List the specific files rather than `.` or a directory, because a directory is walked and anything else that looks like a resource gets created too.